A museum's audio-guide producer generates hour-long tour scripts. A top-tier model plans tours well but is expensive for that much text, and a cheaper model wanders without a plan.

The advisor tool (beta, header `advisor-tool-2026-03-01`) splits the work. An executor such as `claude-haiku-5-5` writes the entire script at its lower rate, while an advisor such as `claude-opus-5-6` supplies guidance that typically runs 400 to 700 text tokens, or 1,400 to 1,800 tokens once thinking is counted. The saving exists because the advisor never writes the final output.

Two separate limits apply in the Messages API. The request's top-level `max_tokens` bounds executor output only and does nothing to the advisor's sub-inference. To cap the advice, put `max_tokens` on the `advisor_20260301` tool definition. Managed Agents, where the advisor is set in the agent's `multiagent` block, has no `max_tokens` option for it.